**Zoom's federated approach and the place of Claude in it**

Zoom describes itself as an AI-first work platform. Its AI assistant, Zoom AI Companion, does not run on a single model. Zoom powers it with Anthropic's Claude alongside other third-party models, an arrangement the company calls its "federated approach." Anthropic published a customer case study on this integration, filed under the Claude Platform.

The main measured result concerns meeting summaries. Once Claude had been added to the federated approach, Zoom AI Companion achieved a 14% accuracy improvement in meeting summaries. That figure is based on Zoom's internal testing.

Anthropic's case study gives three reasons Zoom chose to integrate Claude: its accuracy, its quality and its safety features. The case study says these align with Zoom's commitment to responsible AI, and that Anthropic's focus on safety and human-driven development resonated with Zoom's own approach.

Speed of adoption is the other theme. Zoom deployed Claude 3.5 Sonnet within two weeks of that model's release. More generally, the case study reported that Zoom's AI features were enhanced within two weeks of new model releases, and it says the rapid adoption of Claude 3.5 Sonnet put Zoom's customers among the first to benefit from those capabilities.